**Q: Non-promptable Claude app is live. What do I watch in production, and what about users who keep poking at the restrictions?**

Watch Claude's replies for any that go beyond the limit your product is supposed to enforce. In a tool meant to answer only from your own content, that would be a reply drawing on something else.

For people who try over and over to get around the limit, throttle them or block them. Monitoring is one of the guardrails that keep limits working, together with screening requests and replies using a lightweight model, checking for workarounds, and testing. When monitoring turns up a gap, fix it, or treat the offering as promptable if a prompt fix isn't possible.